When a business owner asks for a campaign without having referenced or pasted an approved brief, Claude is told to ask whether they have one from the content-strategy skill or would like to write one now. The brief is the first of five things confirmed before any posting calendar is built; the other four are the Canva tier, the HubSpot tier, brand assets and a generation budget. Together these make up the pre-flight step of canva-creator, a skill in Anthropic's small-business plugin.